To explain a driver of a trial forecast, a Summary bullet has three jobs: identify the quantity, name the trials and numbers that pin it, and give the range showing its effect on the answer. It does this in 2–4 full sentences, without compressed clauses, stacks of numbers in parentheses or " — " chains. When the text is condensed, it may not be shortened by cutting sentences down to fragments. These are the requirements for the "What drives it" bullets in the style guide of Anthropic's Clinical Trial Forecast skill.